**Going from a reported vulnerability to a resolved one in a single session**

An engineer working in Claude Code or Claude may want to open a reported vulnerability, repair the code, and resolve the finding without starting a separate session for each step. That workflow is supported for Claude Security, the beta feature for Claude Enterprise accounts that watches codebases and tracks each finding until it is fixed. The piece that brings the finding into the session and allows all three steps there is the Claude Security connector.